**Our EU region shows storage status `active`, so I've stopped looking at `failed_checks`. An active region can't have failures, can it?**

It can. In the Claude API's Google-managed data controls (beta), which cover a user profile's customer-owned Cloud Storage buckets for Claude on Google Cloud's Agent Platform, `active` tells you the bucket passed verification and the region applies it. An active region is also verified daily, and its `failed_checks` array lists whatever the latest reported daily verification failed. The array is empty only when that verification passed. So a region can read `active` and still report problems. Keep reading `failed_checks` for active regions; each entry's `message` says what failed and, where the end customer can fix it, what to change.